Extended prompt caching is an Anthropic API option, announced in public beta on May 22, 2025, that gives cached prompts a 1-hour time to live (TTL). Developers can choose between it and the standard 5-minute TTL for prompt caching. The 1-hour TTL lasts 12 times longer than the standard one, and opting for it comes at an additional cost.